**`session.error` after a web tool setting goes stale in Claude Managed Agents**

`session.error` is the event that a Claude Managed Agents session emits when a `web_search` or `web_fetch` setting passed validation earlier but is no longer valid. The session finds this out because it checks the configuration a second time, at the moment it first initializes the tool. After emitting the event, the session goes back to the `idle` state and makes no retry. Managed Agents is in beta and requires the `managed-agents-2026-04-01` header.